The `project_ids[]` filter on List chats in the Compliance API (Claude Enterprise) finds the chats that keep a classic project, one that bundles chats, from being deleted with a 409. It cannot be sent alone: at least one `user_ids[]` value is required, and List organization users supplies those IDs. Each returned chat is then deleted, permanently, or moved out of the project in claude.ai, and the project delete is retried.

```
GET /v1/compliance/apps/chats?user_ids[]={user_id}&project_ids[]={project_id}
DELETE /v1/compliance/apps/chats/{claude_chat_id}
```